Four dimension slots remain in a Claude Platform usage or cost report once it groups by project, because `claude_project_id` takes one of the five that the Usage and Cost Analytics API allows in `group_by`. A project tag grouping such as `tags.claude_project[cost_code]` uses no slot, though project tags have a separate cap of their own. Grouping by project or project tag is in beta (`analytics-usage-cost-2026-08-24`).